**Code review: extracting character traits with an open-ended Claude tool**

The change under review uses the Anthropic Python SDK and tool use, in which Claude's call to a defined tool supplies JSON, to pull traits from character descriptions. Here `client` is an `Anthropic()` instance and `description` is the input text.

```python
tools = [{
    "name": "print_all_characteristics",
    "description": "Prints all characteristics which are provided.",
    "input_schema": {"type": "object", "additionalProperties": True},
}]
response = client.messages.create(
    model="claude-haiku-5-5", max_tokens=4096, tools=tools,
    messages=[{"role": "user", "content": description}],
)
```

**Schema: approved.** The traits differ from one character to the next, so the exact object shape is unknown up front. An object with `additionalProperties` set to `True` is the schema that the Claude Cookbook's JSON extraction recipe (April 3, 2024) uses in this situation.

**Prompt: needs instructions.** An open schema lists no fields, and the recipe pairs it with a prompt that tells Claude how to use the tool. Say that the tool accepts any number of inputs, each keyed by the characteristic's name and holding its value, and give samples.

**Tool selection: add `tool_choice`.** The recipe's unknown-keys example picks the tool with a request parameter next to `tools`, `model`, `max_tokens=4096` and `messages`.

```python
query = f"""Given a description of a character, your task is to extract all the characteristics of the character and print them using the print_all_characteristics tool.
The print_all_characteristics tool takes an arbitrary number of inputs where the key is the characteristic name and the value is the characteristic value (age: 28 or eye_color: green).
<description>
{description}
</description>
Now use the print_all_characteristics tool."""

response = client.messages.create(
    model="claude-haiku-5-5",
    max_tokens=4096,
    tools=tools,
    tool_choice={"type": "tool", "name": "print_all_characteristics"},
    messages=[{"role": "user", "content": query}],
)
```

**Downstream code: expect keys chosen by the model.** For a tall man with a beard, a scar on his left cheek, a deep voice and a black leather jacket, `claude-haiku-5-5` produced `height`, `gender`, `facial_hair`, `distinguishing_marks`, `voice` and `clothing`. The schema named none of these.